**Q: I'm reading through the storage types in the Claude API's beta Google-managed data controls. Which one represents the bucket a region uses, and which one tells me about a verification that didn't pass?**

`BetaGoogleManagedStorageBucket` is the bucket configured for a region. `BetaGoogleManagedStorageFailedCheck` describes one check that a verification attempt failed, so each such object covers a single check.

Two nearby types are easy to confuse with the first. `BetaGoogleManagedBucketReference` names a Cloud Storage bucket by `bucket_name` and `project_number`, and `BetaGoogleManagedRetiredBucket` is a bucket that a region has retired. All four objects belong to the beta data controls for user profiles, which manage encryption keys and storage buckets for Claude on Google Cloud's Agent Platform.